**Information stored in an image file but not visible in the picture**

A developer might send a photo to Claude Sonnet 5.6 through the Claude API and expect it to report details embedded in the file alongside the pixels. Those details never reach this model or any other Claude model, and none of them is parsed. If the task needs such a value, the application can read it and include it in the prompt as text. The data that Claude vision leaves out in this way is image metadata.